An existing results directory from a prior eval is kept, file layout included, when hill-climbing a Claude-powered app (changing it round by round and rerunning a fixed eval). What matters is the per-case data that each run produces: the full transcript, `model`, `usage` and the grade dict, all taken from the same model call. The default layout under `.claude/hillclimb/<flow>/` is meant for projects that are starting fresh.